**Q: My reading is that Canopy API errors come wrapped in an `error` key instead of sitting at the top level. Do I have that right?**

Yes. The Canopy build plan, which specifies a project management app in Anthropic's archived riv2025-long-horizon-coding-agent-demo repository, defines `ErrorResponseSchema` with a single top-level `error` object. Inside it are a string `code`, a string `message` and an optional `details` field. `details` is typed as `z.record(z.unknown())`, so it is a keyed object whose values are left unconstrained.

```typescript
export const ErrorResponseSchema = z.object({
  error: z.object({
    code: z.string(),
    message: z.string(),
    details: z.record(z.unknown()).optional(),
  }),
});
```

The schema sits in `shared/src/schemas/common.ts`, and the plan also says that errors use standard HTTP status codes.